"Take 2 tablets every 6 hours as needed" is the written direction in the drug-order example of the `fhir-developer` skill, part of Anthropic's Claude for Healthcare plugin. Beside that `text`, the schedule and the amount appear in structured form:

```json
"timing": {"repeat": {"frequency": 4, "period": 1, "periodUnit": "d"}},
"doseAndRate": [{"doseQuantity": {"value": 2, "unit": "tablet"}}]
```

The drug, Acetaminophen 325 MG, carries RxNorm code `1049502` from `http://www.nlm.nih.gov/research/umls/rxnorm`. The three dosing fields sit together in the `dosageInstruction` array of the skill's sample FHIR R4 MedicationRequest.